`Anthropic::MessageParam` used as a Sorbet type no longer accepts a message instance in v2 of the Claude API Ruby SDK (API version `2026-10-21`). Sorbet users type messages as `Anthropic::MessageParam::Variants`, which covers the user, assistant, and system classes, or as `BetaMessageParam::Variants` in beta. `MessageParam::OrHash` has been removed, and each of the three role classes provides an `OrHash` of its own.